**Turning on real-time output in the Claude Agent SDK**

To receive raw API events while Claude is still responding, change one setting in the options passed to `query`. The Claude Agent SDK then adds `StreamEvent` messages to the sequence you iterate over, and `AssistantMessage` and `ResultMessage` keep appearing as before. The setting is spelled differently in each language. Python takes it on `ClaudeAgentOptions`:

```python
ClaudeAgentOptions(include_partial_messages=True)
```

In TypeScript it goes inside the `options` object:

```typescript
options: { includePartialMessages: true }
```